Keeping a month-end close on track means ordering the tasks, knowing which depend on which, and following their status; in Claude Cowork's Finance plugin, that is the role of `/close-management`. Producing an income statement, a balance sheet and a cash flow statement, compared period over period and with variances analyzed, is a separate need, and the plugin skill that meets it is `/financial-statements`.